`PdfWriter` is the pypdf class that Anthropic's `pdf` skill (anthropics/skills repository) uses to merge PDFs. The recipe creates a single `PdfWriter()`, opens each input file with `PdfReader`, adds every page through `writer.add_page(page)`, and saves the result with `writer.write(output)` to a file opened in `"wb"` mode.

```python
from pypdf import PdfWriter, PdfReader

writer = PdfWriter()
for pdf_file in ["doc1.pdf", "doc2.pdf", "doc3.pdf"]:
    reader = PdfReader(pdf_file)
    for page in reader.pages:
        writer.add_page(page)

with open("merged.pdf", "wb") as output:
    writer.write(output)
```